A webcomic studio attached a bundle of lettering scripts to its Claude agent. In the studio's worker startup there is a step that fetches those scripts by hand, followed by a permissions fix that someone added after the scripts refused to execute. A new hire wonders whether either step is needed.

In a self-hosted Claude Managed Agents sandbox, such bundles are the agent's skills, and the SDK can fetch them. When `AgentToolContext` is given both `client` and `session_id`, it downloads the attached skills into `{workdir}/skills/<name>/` before tool calls begin. With `workdir="/workspace"` and a skill named `lettering`, the files land in `/workspace/skills/lettering/`.

Files downloaded by the SDK or the `ant` CLI are marked executable automatically, so both home-made steps can go. If the studio keeps its own download code instead, the permissions fix must stay, because setting permissions is then the studio's job.